**Naive screenshot pruning and the prompt cache**

Naive screenshot pruning, as the README of Anthropic's computer-use-best-practices quickstart describes it, follows the rule "keep the last N images, replace older ones with a placeholder". The README explains why this works against prompt caching. Caching only helps if the prefix of the request, its leading portion, is byte-identical between calls. Once the history exceeds N images, the rule replaces a different image on every single turn. The prefix therefore changes each turn, and the cache misses each turn.